**Reading a page's accessibility tree instead of controlling a desktop**

Controlling a whole desktop is one way to automate a web application. Another is to stay in the browser viewport and work from the page's own structure: its accessibility tree, elements, forms, and tabs. The Claude API gained that second approach on August 19, 2026, for Claude Opus 4.8, Claude Sonnet 5, Claude Opus 5, Claude Mythos 5, and Claude Fable 5. The developer's application had to host the browser, since the feature was a client toolset. It shipped as the browser use tool, `browser_toolset_20260801`.